**Q: Logging `messageStream.finalMessage()` from Claude's TypeScript tool runner doesn't print the message I expected. What's the right way to read a streamed turn?**

Await it. When you create the beta tool runner with `client.beta.messages.toolRunner` and `stream: true`, each `for await` iteration yields a `BetaMessageStream` for one turn. That stream is iterated with its own `for await` to get events, and `await messageStream.finalMessage()` gives the accumulated message.

```typescript
const client = new Anthropic();
const runner = client.beta.messages.toolRunner({
  model: "claude-opus-5-6",
  max_tokens: 1024,
  messages: [{ role: "user", content: "What is 15 + 27?" }],
  tools: [calculateSumTool],
  stream: true
});

for await (const messageStream of runner) {
  for await (const event of messageStream) {
    console.log("event:", event);
  }
  console.log("message:", await messageStream.finalMessage());
}
```

`calculateSumTool` stands for a tool you defined with the SDK's helpers, and the runner executes it when Claude calls it.